**Our Ruby worker talks to the Claude API using the token from `ant auth login`. I've been bouncing the process each time I renew that token, on the theory that the client only loads credentials at startup. Is the restart needed?**

No, you can drop it. After the access token stored by `ant auth login` is renewed, the Anthropic Ruby SDK picks up the new token the next time it makes a request. The running worker can stay up.

The renewal itself is still your job, because the SDK won't do it. Run `ant auth print-credentials --access-token > /dev/null`, which renews and saves a token that has expired or expires within 2 minutes. Your worker's following request then uses the saved token.